A support lead asks Mei, an operations engineer, why one cash deposit was rejected. Mei has been scrolling through console logs to reconstruct the story.

If her reviewer follows the Claude Cookbook fraud-review example for Claude Managed Agents and MongoDB Atlas, the `transaction_id` ties the case together. She reads `lane` and `status` from `transactions`; `decision`, `reviewed_by` and `confidence_score` from `transaction_decisions`; and the `audit_events` sorted by `timestamp`. The receipt in `mandate_receipts` is looked up by the transaction's `mandate_id`. Decisions and audit events are append-only, so those two queries are scoped to the current run with `{"$gte": run_start}`, where `run_start` was recorded just before kickoff. In this Python code, `db` is the `pymongo` database and `coll` is the transactions collection.

```python
case = "txn-review-struct"
txn = coll.find_one({"transaction_id": case}, {"_id": 0, "embedding": 0})
decision = db["transaction_decisions"].find_one(
    {"transaction_id": case, "created_at": {"$gte": run_start}}, {"_id": 0}
)
trail = (
    db["audit_events"]
    .find({"transaction_id": case, "timestamp": {"$gte": run_start}}, {"_id": 0})
    .sort("timestamp", 1)
)
if txn.get("mandate_id"):
    receipt = db["mandate_receipts"].find_one({"mandate_id": txn["mandate_id"]}, {"_id": 0})
```